**Say the EFS ingest role may write to `media/`. What about an object key that begins `safeguards-data/media/`?**

That key is covered too. In Enterprise Frontier Safeguards (EFS, in beta) customer-owned storage on Amazon S3, five IAM roles have permissions that carry over to the same prefixes under `safeguards-data/`: `ingest`, `read`, `maintenance`, `media-erasure` and `verify`. A permission on `slab/` therefore applies to `safeguards-data/slab/`, and one on `media/` applies to `safeguards-data/media/`. The rule is stated for those five roles, and `transcripts` and `review` aren't among them.

The bucket's own settings follow suit, since both the lifecycle rules and the bucket policy cover the `safeguards-data/` prefixes.